**Q: A new team just got its own namespace in our production Kubernetes cluster and needs Claude API access. Should I register another federation issuer for them?**

Add a rule instead. In Workload Identity Federation, a federation issuer (`fdis_...`) registers an identity provider, and you typically register one for each environment. A production EKS cluster, a staging cluster, and GitHub Actions would be three separate issuers. A new namespace inside production is still the same environment.

A federation rule (`fdrl_...`) binds an issuer to a service account, and a single issuer can have many rules: one for each team, namespace, or permission level. Create a rule on your existing production issuer that matches the new namespace's workloads. When the team later runs in staging, that rule belongs on the staging cluster's issuer.